Which versions does a Claude Managed Agents agent have, and when was each one updated? A Ruby script can answer with only the agent's ID. It requests the list, iterates over all pages with `auto_paging_each`, and prints the number from `version` and the time from `updated_at`, formatted by `iso8601`. The request itself is `client.beta.agents.versions.list`, found in the SDK's beta namespace.

```ruby
versions = client.beta.agents.versions.list(agent.id)

versions.auto_paging_each do |v|
  puts "Version #{v.version}: #{v.updated_at.iso8601}"
end
```